The cache-preserving form of a mid-conversation instruction in the Claude API leaves top-level `system` byte-identical, with its `cache_control` marker, and adds a `role: "system"` message behind the cached history. In the request sketch below, `...history` stands for the earlier turns. The form requires a model and platform that support such messages, which rules out Claude Sonnet 5.

```json
"system": [{"type": "text", "text": "<stable core>", "cache_control": {"type": "ephemeral"}}],
"messages": [
  ...history,
  {"role": "user", "content": "..."},
  {"role": "system", "content": "Terse mode enabled - keep responses under 40 words."}
]
```